Pointing `organization_id` and the credentials at a different organization once caused Terraform to remove organization-level resources, workspaces among them, from state and recreate them there. From release 0.2.0 (2026-12-15), the Anthropic Terraform provider leaves state untouched and halts `plan`, `apply` and `destroy` with "Resource belongs to another organization". Three cases escape the check: an `organization_id` of `unchecked`, RBAC groups along with their members, and any resource created by an earlier version that hasn't been updated since.